**Vendor-hosted login and other requirements for Continue with Claude**

A developer whose login page and authorization endpoint are hosted by a vendor can still offer Claude sign-up from a connector, a beta feature, provided the developer has control of both. The list of needs also includes a homepage whose domain they can prove they control, plus the Admin role in a Claude Console organization. Finally, people need a page on which they let Claude or another OAuth client into their account with the developer. That page is called the permission screen.